**I've built plenty of web pages where a download button is just a link to a `blob:` URL. Why does nothing happen when I do that in a Claude Code artifact?**

That technique is blocked there. The artifact viewer on claude.ai, where pages published from Claude Code are displayed, blocks any download the page starts itself, and that includes links to `data:` or `blob:` URLs.

Files have to go through the downloads capability that claude.ai gives artifacts, which lets a button or other control hand the viewer a file the page generates. If your page has download buttons built the other way, ask Claude to rebuild them with the downloads capability. Claude declares that capability as part of publishing.